**The `skills-dir` marketplace source type**

`skills-dir` is a Claude Code marketplace source type with no fields, used in the administrator policy lists. Placed in `strictKnownMarketplaces`, the allowlist, it allows skills-directory plugins. Placed in `blockedMarketplaces`, the blocklist, it stops skills-directory plugins from loading. It fails in `extraKnownMarketplaces` with `Unsupported marketplace source type`, and `claude plugin marketplace add` doesn't produce it.

```json
{ "source": "skills-dir" }
```